Stack Overflow is a plugin listed in the Claude marketplace on claude.com. Its listing says that it enables AI tools and agents to access trusted developer knowledge from Stack Overflow, and sums this up in the tagline "Access Stack Overflow's trusted content". The word "trusted" is the listing's own description of that material. An "Add to Claude" link appears on the plugin's page.